**`blocked_domains`: exact reach**

`blocked_domains` (Java and PHP `blockedDomains`, C# and Go `BlockedDomains`) on a Claude Managed Agents (beta) web tool stops the hosts you name along with their subdomains. Every other host stays reachable. A web archive, a cache, a mirror, or a related domain missing from the list can still hand the agent the same content. It should not be relied on for security; put the hosts you trust in `allowed_domains` instead.